**I asked Claude Code to continue the Explore agent's research from earlier and it couldn't. Did I do something wrong?**

You likely ran into a limit of that agent. Claude resumes a subagent by addressing it, and normally it receives an agent ID when the subagent completes. The built-in Explore and Plan agents are the exception, because they can finish without giving Claude an ID to resume them with.

When you know the work will continue later, ask Claude to use the `general-purpose` subagent or a custom subagent that you defined. For example, a multi-step investigation that you plan to extend with follow-up questions fits `general-purpose` better than Explore.